**Q: What is CMO Studio in the Claude marketplace?**

CMO Studio is a plugin listed in the Claude marketplace for putting apps online from Claude Code, Cursor or any AI agent. Its listing says it brings four services together in one place: hosting, Postgres databases, file storage and transactional email. The hosting, according to the listing, covers Node.js, Python, .NET and static projects. The listing also describes how the work is divided: the agent does the work over MCP, the protocol through which it reaches the service, and the user approves the deletes. These descriptions are the listing's own claims about the plugin.